**How to generate a branded PowerPoint deck with two skills in one request**

This procedure uses the Claude API with the Anthropic Python SDK and follows the Claude Cookbook custom skills tutorial of October 15, 2025. It pairs a custom skill (one you upload) with Anthropic's pre-built `pptx` skill for PowerPoint.

1. Upload the brand skill from `custom_skills/applying-brand-guidelines` with the display name "Corporate Brand Guidelines", and save its ID as `brand_skill_id`. This skill keeps documents on corporate brand standards. It applies consistent colors, fonts and layouts, ensures logo placement and usage, and maintains professional tone and messaging. PowerPoint is one of its formats, along with Excel and PDF.
2. List both skills in `container`, the request parameter that attaches skills to a message.
3. Add the code execution tool and the three beta flags, and call the beta Messages endpoint.
4. Describe each slide in the prompt, and tell Claude to apply the brand's colors, fonts and formatting standards.

```python
response = client.beta.messages.create(
    model="claude-sonnet-5-5",
    max_tokens=4096,
    container={
        "skills": [
            {"type": "custom", "skill_id": brand_skill_id, "version": "latest"},
            {"type": "anthropic", "skill_id": "pptx", "version": "latest"},
        ]
    },
    tools=[{"type": "code_execution_20250825", "name": "code_execution"}],
    messages=[{
        "role": "user",
        "content": """Create a 3-slide PowerPoint presentation following Acme Corporation brand guidelines:
Slide 1: Title slide for "Q4 2025 Results"
Slide 2: Revenue Overview with a chart showing Q1-Q4 growth
Slide 3: Key Achievements (3 bullet points)
Apply all brand colors, fonts, and formatting standards.
""",
    }],
    betas=[
        "code-execution-2025-08-25",
        "files-api-2025-04-14",
        "skills-2025-10-02",
    ],
)
```

In the tutorial the model comes from the `ANTHROPIC_MODEL` environment variable, and `claude-sonnet-5-5` is the default.